**`user_id` and `email` identify a group member**

`user_id` and `email` are the fields that identify a person in a Claude Compliance API group member record, alongside the `created_at` and `updated_at` timestamps:

```json
{
  "user_id": "user_01WxYzAbCdEfGhJkMnPqRsTu",
  "email": "priya@example.com",
  "created_at": "2025-06-01T10:00:00Z",
  "updated_at": "2025-06-15T14:30:00Z"
}
```

For the member's full name, look the person up in the organization users list. The `user_...` value in `user_id` is the same identifier that the Activity Feed, the chat list and the remote session list accept.